Don't link your Azure subscription to Anthropic on your own if customers of yours reach Claude through a product that you run on Claude in Microsoft Foundry. Linking an account yourself is the normal way to get Anthropic programs to apply on a cloud, but this setup is an exception to it. Go to your Anthropic account team, which links your Foundry organization in place of a self-linked Azure subscription.